**The Claude mobile app and the `/mobile` command**

The Claude mobile app, available for iOS and Android, lets you monitor Claude Code cloud sessions from your phone. The Claude Code CLI has a shortcut for installing it:

```text
/mobile
```

This command shows a QR code for claude.ai/mobile, which opens the right app store for your phone. Cloud sessions are available on Pro, Max, Ultra, and Team plans, and for Enterprise users with a seat that includes Claude Code.